Creating a Zoom whiteboard by import and checking how that import stands are listed under different classic OAuth scopes in the Zoom plugin for Claude, found in anthropics/knowledge-work-plugins. For the status check, Get whiteboard import status, the user-level scope is `whiteboard_import:read` and the account-level scope is `whiteboard_import:read:admin`. For Create a new whiteboard by import, the matching scopes are `whiteboard_import:write` for a user and `whiteboard_import:write:admin` for the account.